The spinner token count in Claude Code, an approximate live tally of the current turn's output shown beside the spinner, resets in two situations: when a new turn starts and when Claude Code compacts the conversation. It isn't always visible. Claude Code hides it until output begins to arrive, whenever the row is too narrow to fit it, and in screen reader mode.